When an application has been running a Claude conversation with a particular system prompt and set of tools, those settings should stay unchanged on the call that asks for a summary. The summary call is separate from the conversation turns, yet its system prompt and tools should match theirs. This guidance applies to requests that use the `compaction` parameter, the Claude API's beta on-demand compaction feature.